**When every item on the checklist passes**

Policy compared, region confirmed, permissions granted: the developer of a restaurant menu-writing tool has run out of ideas, and his AWS key still won't attach to the workspace. He has started editing policy lines at random.

On Claude Platform on AWS, a better source of evidence exists for a stubborn customer-managed encryption key (CMEK) failure. In CloudTrail, he should look for the denied `kms:` event, searching in the AWS account that holds the key.

That event shows the calling principal, which tells him whose call was refused. For cryptographic calls, it also shows the encryption context, which he can set beside the conditions in the key policy. After fixing the cause, he clicks **Save** again. Claude Platform on AWS has no **Verify** step, so key problems show only on attaching.